A board-game studio's developer blocks an unannounced expansion's name from staff chats with Claude. The block works on typed messages, yet a screenshot of the rulebook page with the name in its heading goes straight through.

The studio uses Inference hooks, the Claude Enterprise feature that posts each governed prompt to the organization's AI security server for an allow or deny verdict. The payload for a prompt check, called a prompt frame, can hold an attachment's metadata and extracted text. It never holds raw file bytes or raw image bytes. Content that exists only as an image, such as a screenshot of a document, is therefore not inspected by a prompt check.

Documents have a related limit: the transcript might contain only the parts that Claude reads as text. The developer records both gaps and doesn't count an allowed prompt as proof that its images were examined.